A law student interning in a company's IP group reads a draft chart and asks why three terms carry warnings and what law sits behind each. Anthropic's litigation-legal plugin answers this in its `/claim-chart` skill, which ties three of its disputed-term flags to authority. A term with prosecution history (amendments, arguments or disavowals) is linked to *Phillips v. AWH Corp.*, 415 F.3d 1303 (Fed. Cir. 2005) and to *Festo* estoppel. A relative term such as "substantially" or "about" is flagged for definiteness risk under *Nautilus, Inc. v. Biosig Instruments, Inc.*, 572 U.S. 898 (2014). A computer-implemented term is flagged for Alice / §101 exposure for invalidity. These flags belong to Step 2 of the patent workflow, the claim construction check, and a lawyer reviews and verifies the draft before relying on it.